A catalog manager's script submits thousands of product descriptions to Claude in bulk every night. The developer who added tracing sees two entries with the same name for each submission and assumes that something is being logged twice.

Nothing is duplicated. For Message Batches API requests, both the Anthropic SDK and the Claude API emit OpenTelemetry spans named `anthropic.messages.batches.<method>`, for example `anthropic.messages.batches.create`. Their kind and parent follow the same rules as `anthropic.messages.create`. As spans for requests, they are `CLIENT` from the SDK and `SERVER` from the API.

The SDK span's child is the API span for that request, and the API span has no children. To count each call once, he can filter on span kind or on `service.name`, which is `claude-platform` on API spans and the application's own name on SDK spans.